**Fifty different IDs, one identical reply**

An aquarium's IT developer is prototyping a weekly report on sessions that staff run on their own machines. Suspecting bad test data, he tries fifty session IDs against the Compliance API. Each attempt returns the same 404:

```text
Local sessions are not available.
```

The IDs are irrelevant here. This `not_found_error` says that the local session endpoints themselves are unavailable to the parent organization. It comes from all of them, including the list endpoint `GET /v1/compliance/apps/sessions/local`, which takes no session ID. A problem with one particular session reads `Local session not found.` instead.

Nothing on the customer side changes the response, whether a new key, another scope or a different setting. The condition can be temporary, so he should try again on the next scheduled run. If it persists, his Anthropic representative needs the `request-id` response header.